"IM-confirmed" is a status that the math reference of Anthropic's `k12-lesson-plan-creation` skill assigns when a teacher is likely using the Illustrative Mathematics (IM) curriculum. Claude is told to look for signals anywhere in the conversation, not just the current prompt. Three kinds count: an explicit name ("IM", "Illustrative Mathematics", "IM 360"); IM-specific terminology (MLRs, cool-down, "Stronger and Clearer Each Time", IM unit or lesson references); or context that makes IM use probable. With signals present, Claude treats the lesson as IM-confirmed and proceeds. With none, the lesson is "not IM-confirmed".